**My plan for a provisioning script: call the Claude Admin API, read a key's secret from the response, write it to our secrets manager. Which endpoint returns the secret?**

None of the key management endpoints does. List API Keys, Retrieve API Key and the others return only a partly hidden hint of a Developer API key's secret, so your script would have nothing usable to store.

To get a key, create one on the API keys page in the Claude Console (`platform.claude.com/keys/api-keys`) and put that value in your secrets manager. Pick the expiration at creation, because it can't be changed afterward. **Never** is the choice meant for keys that you keep in a secrets manager and rotate yourself.